**I'm new to the Claude API and using Ruby. Do I have to hand my API key to the client in code, or can it pick the key up somewhere?**

It can pick it up. In the Anthropic Ruby SDK, the client reads the `ANTHROPIC_API_KEY` environment variable by default. These two forms therefore use the same key:

```ruby
# Explicit
anthropic = Anthropic::Client.new(
  api_key: ENV["ANTHROPIC_API_KEY"]
)

# api_key omitted
anthropic = Anthropic::Client.new
```

The first version spells out the default through the `api_key` argument. The second leaves the argument out. If `ANTHROPIC_API_KEY` is set in the environment where your Ruby process runs, the shorter form is all you need.